Moving a URL-reading workflow between Claude Platform products changes both the setup and the available settings. In Managed Agents nothing needs to be added, because the agent toolset has web fetch on by default; the trade-off is that `citations`, `cache_control` and `max_uses` are not offered. In the Messages API the capability is opt-in per request, through an entry in the request's `tools` array, shown here in Python:

```python
tools=[{"type": "web_fetch_20260318", "name": "web_fetch"}]
```